**Any case where EFS on Bedrock doesn't call for our own bucket?**

*Everything I read says to connect an S3 bucket. Exceptions?*

One, and it's narrow. For Claude Opus 5.6 on Amazon Bedrock, you don't need an Amazon S3 bucket if AWS confirms that zero data retention is on for that model. Both parts matter: the model is Claude Opus 5.6, and the confirmation comes from AWS. Don't carry that result over to other models. Ask AWS first if you want to use any of them without a bucket. Outside the exception, Enterprise Frontier Safeguards (EFS), in beta on Bedrock, is live only after your own bucket is connected, and until then copies of prompts and responses sit in storage that AWS manages.